Before parsing a block's tool input or waiting for its thinking signature, a Claude Messages API stream handler should check whether the block belongs to the final `content`. On requests that enable Resumable Messages, which are in beta, a block can be excluded from it, and code should then skip both steps. The marker is `incomplete: true` on the block's `content_block_stop` event.